The Interceptors Charter is the charter of the Model Context Protocol (MCP) Interceptors Working Group, and its changelog recorded the initial version on 2026-04-21. The charter sets out the group's mission: to standardize how context operations are intercepted, validated and transformed at key points in the agentic lifecycle. It also covers the group's scope, leadership, decision rights, active work items and success criteria.